**`agent.custom_tool_use`: calls closed by the server**

An `agent.custom_tool_use` event in Claude Managed Agents (beta) marks a custom tool call, and the server can close that call before the client answers it, for example at an interrupt. This can happen whether or not the event carries `evaluated_permission`. When it does, a result for the event's id that the client did not send appears on the thread that made the call. The call is then over: the client must not start the tool, must stop it if it is running, and must send nothing more for that id.